Ren wrote a generic Go helper that accepts a `*pagination.Page[T]` and feeds an inventory report of the company's Anthropic organization. It compiles for workspaces and their members, but a type error appears when Ren passes it the result of listing rate limits.

The Anthropic Go SDK uses two page types for these List methods. `client.Organization.Workspaces.List` and `client.Organization.Workspaces.Members.List` return `pagination.Page[...]`. `client.Organization.Workspaces.RateLimits.List`, `client.Organization.Workspaces.ServiceAccounts.List` and `client.Organization.RateLimits.List` return `pagination.PageCursor[...]`. Ren needs a second helper whose parameter is a `*pagination.PageCursor[T]`. The five result types are these:

```go
var workspaces *pagination.Page[anthropic.Workspace]
var members *pagination.Page[anthropic.WorkspaceMember]

var workspaceLimits *pagination.PageCursor[anthropic.WorkspaceRateLimit]
var serviceAccounts *pagination.PageCursor[anthropic.ServiceAccountWorkspaceMember]
var orgLimits *pagination.PageCursor[anthropic.OrganizationRateLimit]
```